After an AI usability test is launched, someone may want to know its status, see the results and the themes in them, set one project beside another, or read single responses closely. Each of these can be done inside a Claude conversation, with no need to leave it, through the marketplace plugin named TheySaid.